Imagine a refactoring agent on claude-sonnet-5-6 that should think hard at every decision yet keep the entire job within a known amount of work. Those are two requirements, and the Claude API has a control for each. Thoroughness of reasoning per step belongs to the effort parameter. The cap on total work across the agentic loop belongs to task budgets, a beta feature (header `task-budgets-2026-03-13`) whose token allowance is advisory. The two are complementary and can be set in the same request.